**Q: Is there a call in the Claude API that shows me all the dreams in my workspace? And what order do they come back in?**

Yes. The List Dreams endpoint, which is in beta, does this: send `GET /v1/dreams`. It returns the dreams that belong to the workspace, sorted newest first, so the most recent dream sits at the top of the results. By default it omits archived dreams and returns up to 20 per request, with a cursor for fetching more. The example request for this beta endpoint includes the header `anthropic-beta: dreaming-2026-04-21`.